**Could someone lay out, start to finish, the request sequence for running my own tools with the Claude API?**

It is a `while` loop keyed on `stop_reason`, the response field that says why Claude stopped:

1. Send your `tools` array together with the user message.
2. Check the response. `stop_reason: "tool_use"` means that it contains one or more `tool_use` blocks, each a request to run a tool.
3. Run the tool for every one of those blocks and format the outputs as `tool_result` blocks.
4. Send a new request with the original messages, the assistant's response and a user message holding the `tool_result` blocks.
5. Go back to step 2 while `stop_reason == "tool_use"`.

Any other stop reason ends the loop.